Leila is implementing a server for her museum's collection catalog. A client has sent the introductory "what do you support?" message, and she needs to know what a proper answer looks like.

The message is `server/discover` in the Model Context Protocol (MCP), version `2026-07-28`, and every server must implement it. An example response:

```json
{
  "jsonrpc": "2.0",
  "id": 1,
  "result": {
    "resultType": "complete",
    "supportedVersions": ["2026-07-28"],
    "capabilities": {
      "tools": {
        "listChanged": true
      },
      "resources": {}
    },
    "_meta": {
      "io.modelcontextprotocol/serverInfo": {
        "name": "example-server",
        "version": "1.0.0"
      }
    },
    "ttlMs": 3600000,
    "cacheScope": "public"
  }
}
```

`supportedVersions` lists the protocol versions the server accepts. The `capabilities` object here says the server offers tools, can report changes to its tool list, and offers resources. `serverInfo` gives a name and version for display, logging and debugging. The last two fields concern caching: `ttlMs` is a freshness hint in milliseconds, one hour in this example, and `cacheScope` indicates who may reuse the response.